**`compact_20260112` with the SDK thread helper**

`compact_20260112` is the edit behind compaction at a token threshold. Message threads (beta) accept one form of it on the Claude API, Claude Platform on AWS, and Claude in Microsoft Foundry. With the SDK thread helper it needs handling in your code. Following `stop_reason: "compaction"`, the helper's next turn receives a 404. The helper then stops using `thread` or replays the whole conversation, `compaction` block included. Messages come before the block in that replay, so the API might not store it. If it isn't stored, the helper replays on every turn or stops using `thread`.